**Q: I've built plenty of text classifiers. How far does Claude get with only category descriptions in the prompt and no example tickets?**

One measured result comes from the Claude Cookbook guide "Classification with Claude". Its simple prompt-only classifier, running Claude Haiku 5.5, scored 74% accuracy on 68 insurance support test tickets across 10 categories. Random guessing should reach roughly 10% with that many categories.

Performance varied by category. Claims Disputes and Account Management reached 1.00 precision and recall. General Inquiries had 0.00 recall, meaning none of its 7 tickets received the correct label, and Billing Inquiries had 0.50 for both precision and recall. The confusion between similar categories suggests that Claude needs more context to make finer distinctions, so the guide next adds retrieved training examples to the prompt.